**Role and scope level when Zoom refuses a user**

Switching from `meeting:write` to the account-level scope `meeting:write:admin` is one of three remedies that the partner-built Zoom plugin suggests when the Zoom REST API refuses a user access. The other two are confirming that the user holds an appropriate role, Admin or Owner, and checking whether the endpoint needs admin-level scopes. In `common-errors.md`, from Anthropic's knowledge-work-plugins repository, these steps apply to the HTTP 403 message "This user is not allowed to access this resource.", which carries Zoom error code `3001`.